**Q: 402 vs 403 vs 413 on the Claude API: what's the difference, and will backoff clear any of them?**

Backoff won't help, because none of the three is retryable. Each one names a different problem:

- **402 `billing_error`** signals a billing or payment problem.
- **403 `permission_error`** means the operation is not allowed for the credential you used. Check your organization's access and workspace settings in the Console.
- **413 `request_too_large`** means the request exceeds size limits. Reduce the input, for example by truncating conversation history, resizing images or splitting large documents into chunks.

In an error handler for the Claude API, send these three down a path that reports the failure rather than into the retry queue, since the payment issue, the access setting or the request size has to change first.